**Never touched the effort setting, and Claude Haiku 5.5 isn't accurate enough for my task. What's the next move?**

Because you haven't lowered effort, try the next tier up, Claude Sonnet 5.5, at that model's default effort. Effort is a Claude Platform lever that trades cost for intelligence, and the rule depends on which problem you have. If quality falls short after you lowered effort, restore it before changing models. If quality falls short and effort was never lowered, which is your case, move up one tier at its default effort. In the opposite case, where quality is fine but costs are too high, try lower effort on the model you already use.